**Three platforms, three storage and key setups**

Where an organization uses Claude determines much of its Enterprise Frontier Safeguards (EFS) setup. EFS is in beta. It provides Zero Data Retention to eligible organizations by writing Sealed Safety Data (prompts, responses and model reasoning, encrypted in Anthropic's format) to a bucket that the customer owns.

| Where you use Claude | Bucket provider |
| --- | --- |
| Claude Platform (the Claude API, set up in the Claude Console) | Amazon S3 or Google Cloud Storage |
| Claude Platform on AWS | Amazon S3 |
| Claude Models on Google Cloud (Anthropic managed) | Google Cloud Storage |

Of the three, only Claude Platform offers a choice of provider. On the other two, the bucket provider matches the cloud in the platform's name, and so does the key service. Claude Platform on AWS offers customer-managed encryption keys (CMEK) through AWS KMS, while Claude Models on Google Cloud (Anthropic managed) keeps those keys in Google Cloud KMS.

Giving every workspace its own bucket is supported on Claude Platform and Claude Platform on AWS, and the selection is made in the Claude Console. Google Cloud Storage adds a step: Anthropic limits how many buckets and workspaces you can have, so the plan goes to your Anthropic account team first.

Access Transparency, the feature that records when Anthropic personnel access your data, also has platform-specific details. Its records extend to everything that the feature covers, yet on Claude Platform, data held in customer-owned storage produces no record. On Claude Platform on AWS, Access Transparency turns on workspace by workspace.